The Zyte Web Data plugin for Claude Code scaffolds the Scrapy projects it creates, meaning that it sets up their starting structure. Its marketplace listing says the projects come with all necessary dependencies and names three of them: `scrapy-poet`, `scrapy-zyte-api` and `web-poet`. The listing introduces those names with the word "including", so it gives them as part of the dependency set and does not call them the complete list.